**Troubleshooting: sticky routing for MCP elicitation causes uneven load and lost calls**

**Setup.** A Model Context Protocol (MCP) server is horizontally scaled. Its tools send elicitation requests (server-initiated requests for user input during a tool call), and the load balancer uses cookies so that the client's follow-up returns to the instance that received the original request. MCP proposal SEP-2322 (Multi Round-Trip Requests, created 2026-02-03) called this statefulness in load balancing and listed it as one of two existing workarounds, the other being a persistent storage layer shared across instances. Cookie routing is often the cheaper of the two. The proposal is Final and is a historical record; consult the current specification for authoritative requirements.

**Load is uneven and costs rise.** Stateful routing breaks normal load balancing models. It also requires special load balancer configuration that is often difficult to manage.

**Follow-ups reach the wrong instance.** The approach needs clients to propagate the cookies. Even with correct routing, the tool must still match the elicitation with the ongoing call.

**A call starts over after an instance goes down.** Sticky routing is not fault tolerant: all state is lost with the instance, and the tool call begins again from scratch. This doesn't necessarily matter for ephemeral tools, which accumulate no server-side state, but it is an issue for persistent tools, which do.

**Long-lived connections are unsupported, or tool instances sit in memory.** The approach relies on an SSE stream and keeps a tool instance in memory on one server indefinitely. A user may answer after days or months, or never. Moving to shared storage does not remove these two problems, because it has the same dependencies.